After approving on Claude's approval page, a person signing up from your connector needs to land on your authorization server, so the redirect URI you send must point there. Every value you send must also be your own, with none reused from the authorization request that Claude sent you. These are two of the changes that turn a regular sign-in-with-Claude request into your sign-in request for connector sign-up, the inner of the flow's two requests. The feature is in beta, and parameters can change.